A freelance bookkeeper named Tomás works with several clients, and each one uses different software for messaging, for tracking tasks and for storing notes. Before adopting the productivity plugin from the anthropics/knowledge-work-plugins repository, he asks whether its workflows were written around one vendor's products.

According to the plugin's CONNECTORS.md file, they were not. It describes plugins as "tool-agnostic," meaning that they describe workflows in terms of categories rather than specific products. The categories it gives as examples are chat, project tracker and knowledge base, among others. A workflow therefore refers to "chat" instead of naming one chat product, and to a "knowledge base" instead of one notes application. For Tomás, the thing to check is which category each client's software belongs to, since categories are the terms in which the workflows are written.